**Q: What happens if I start Step 3 of Anthropic's clinical-trial-protocol skill a second time?**

If the metadata already shows `step_3_status` as "completed", the clinical-trial-protocol skill in Anthropic's anthropics/healthcare repository has Claude warn you and offer three choices:

```
Warning: Phase 3 appears to be already completed.
Metadata shows: step_3_status = "completed"

Would you like to:
  1. Skip Step 3 and continue to Phase 4
  2. Regenerate Step 3 (will overwrite Sections 6-7)
  3. Exit
```

Skipping moves on to the fourth step. Regenerating overwrites protocol Sections 6-7, which cover the study intervention and discontinuation/withdrawal and which Step 3 writes to `waypoints/03_protocol_intervention.md`. The third choice exits.